Detaching a Claude Tag Bundle that a person attached works, and so does a setup request without a settings object once setup already exists, which answers `200` like a read. Sending settings (in setup or in an update), attaching a Bundle, removing the conversation, or requesting first-time setup all fail with `400`. This pattern of results identifies how the Claude Tag API handles a Slack group direct message. The API is in beta and available only to Claude Enterprise organizations.